**Sentiment classifier relied on a seeded "Label:" turn. What now?**

*New to migrations. Our Claude Haiku 4.5 request ends with an assistant message reading "Label:" so the model replies with positive, negative or neutral and no intro. We're moving to Claude Haiku 5.5.*

That seeded message is an assistant prefill, and Claude Haiku 5.5 returns a 400 error for it. End `messages` with a user turn and cover its jobs another way.

For classification, use a tool with an enum field, which in your case would list the three sentiment values. Where a prefill fixed the output format more generally, structured outputs take its place. The other job your prefill did was skipping the introduction, and for that you ask for a direct answer in the system prompt.